The scvi-tools skill is one of the analysis skills in the Bio-Research plugin, which Anthropic publishes in the GitHub repository anthropics/knowledge-work-plugins. Its definition sits in the file `bio-research/skills/scvi-tools/SKILL.md`. The skill gives guidance on single-cell analysis done with deep learning, using the scvi-tools framework. In the skill's own words, scvi-tools is "the leading framework for probabilistic models in single-cell genomics."